A business school student preparing a class presentation on back-office work in banking needs a concrete picture of what staff actually did all day before automation arrived, and why mistakes mattered.

Anthropic's MVB Bank case study describes that starting point. MVB operates in a highly regulated industry where nearly every process requires extensive documentation that someone must read, check and record. Before the bank automated with Claude, its loan operations staff worked through loan files by hand. They pulled out the figures each process needed and keyed them into the bank's systems. The cost came in two forms. Every hour of data entry was an hour an experienced banker was not spending on customers or harder problems. And every figure had to be right, or the bank risked questions from regulators. The student can present both as the reasons MVB looked to automate the work.